**Q: Our legal team assumes Enterprise Data Controls has its own agreement, separate from Enterprise Frontier Safeguards. Do we sign twice on Claude Platform?**

No. On Claude Platform there is a single set of terms for both Enterprise Frontier Safeguards (EFS, in beta) and Enterprise Data Controls. You accept it once, and you need to accept it whichever of the two you want, including when Enterprise Data Controls is all you're after.

Acceptance comes during setup in the Verification Portal, after your application is approved. You confirm the program requirements and then accept the terms. Because you can't take that acceptance back yourself, first have the team read what getting access changes for your linked organizations. The program requirements can take time to meet, so start preparing while the application is in review.